**Q: I got Claude generating slide decks with the pptx skill. I assume Excel output needs a totally different configuration, with its own type and version?**

No, just one value changes. In the Claude Cookbook's financial Skills notebook (Python, Anthropic SDK 2.0.0 or later), the skills list that selects Anthropic's Excel skill differs from the PowerPoint one only in `skill_id`:

```python
# Excel workbook
[{"type": "anthropic", "skill_id": "xlsx", "version": "latest"}]

# PowerPoint deck
[{"type": "anthropic", "skill_id": "pptx", "version": "latest"}]
```

Both lists keep `type` as `"anthropic"` and `version` as `"latest"`. Swap `"pptx"` for `"xlsx"`, then write a prompt that describes sheets instead of slides. The notebook uses this `xlsx` list for both its financial dashboard workbook and its portfolio analysis workbook.